`client.beta.messages.stream` in the Claude API Python SDK accepts `diagnostics` for cache diagnostics, the comparison that explains prompt cache misses. In the event stream, the full `diagnostics` field arrives on `message_start`, and the SDK exposes it on the message from `stream.get_final_message()`. Below, `client` is an `anthropic.Anthropic()` instance, `r1` is the previous response, which opted in, and `SYSTEM` is the system prompt it used.

```python
with client.beta.messages.stream(
    model="claude-opus-5-6",
    max_tokens=1024,
    cache_control={"type": "ephemeral"},
    system=SYSTEM,
    messages=[
        {"role": "user", "content": "Summarize section 1."},
        {"role": "assistant", "content": r1.content},
        {"role": "user", "content": "Now summarize section 2."},
    ],
    diagnostics={"previous_message_id": r1.id},
) as stream:
    for text in stream.text_stream:
        print(text, end="", flush=True)
    r2 = stream.get_final_message()

print(r2.diagnostics)
```